**Worked example: counting silent steps in a long refactoring run**

A developer asks an agent on Claude Fable 5.1 to rename a function across a large repository. The job takes dozens of consecutive tool calls on the Claude API. The application displays progress updates, the short notes that Claude writes between tool calls, by setting `display: "updates"` and sending the `thinking-display-updates-2026-08-18` beta header. The feature is in beta.

Well into the run, the display stops changing while the tool calls continue. This matches how Claude Fable 5.1 behaves: in long chains of tool calls it writes fewer updates, so a busy agent can go quiet.

The first measure is a request in the system prompt, such as "Tell the user briefly what you found and what you are checking next." The developer adds that line and also applies the pattern named "Reminding a quiet agent to send progress updates", which has two parts:

1. Count the tool-calling steps that were silent.
2. Send a turn-scoped system message that asks Claude for an update.

This application calls a step silent when the response has a tool call and no `thinking` block with text. The test depends on `"updates"`, because under `"summarized"` nothing tells updates from reasoning, and under the default `"omitted"` the update blocks are empty. The Python counter reads the `content` array of each response:

```python
def next_count(silent_steps, content):
    has_update = any(b["type"] == "thinking" and b["thinking"] for b in content)
    has_tool = any(b["type"] in ("tool_use", "server_tool_use") for b in content)
    if has_update:
        return 0
    return silent_steps + 1 if has_tool else silent_steps
```

When the count reaches a threshold that the developer has picked, the loop sends the turn-scoped system message asking for an update.